**What must happen to a malformed wallet address before upload to Tres**

A row whose address format is invalid cannot go into a Tres Finance upload as it stands. The user has two ways forward, correcting the row or removing it, and one of them is required before upload. Claude flags the problem by marking the wallet as an error in the preview, as directed by tres-wallets-upload, the wallet onboarding skill in the TRES Finance plugin for Claude Code.